**Q: Writing an MCP client. Is it safe to show a spinner until the "elicitation complete" message shows up?**

Not without a way out. MCP proposal SEP-1036 (created 2025-07-22) states that delivery of `notifications/elicitation/complete` is not guaranteed, so clients must not wait for it indefinitely. If it never arrives, your client SHOULD give the user a manual way to continue the interaction.

The server sends this notification when an out-of-band interaction begun by URL mode elicitation (the user visiting an external URL) is completed. When it does arrive, your client MAY use it to automatically retry a request that received a URL elicitation required error, to update the user interface, or to otherwise continue. SEP-1036 is a Final historical record, and the current MCP specification takes precedence on requirements.